A breaking change that almost nobody is expected to notice does not have to wait for a major release of the `anthropic` package. When the vast majority of users are not expected to be impacted in practice, the change may arrive in a minor version. This is one of three listed kinds of backward-incompatible change that the Anthropic Python SDK allows in minor versions, as exceptions to its general use of SemVer (Semantic Versioning).